# How to use refusal fallback in Java, PHP and Ruby

The Claude SDKs for Java, PHP and Ruby include a beta middleware that retries a refused Create a Message call with entries from a fallback list. These steps cover passing its state object and reading non-streaming results.

**Step 1: create and pass the state.** In Java:

```java
BetaFallbackState state = BetaFallbackState.create();
RequestOptions.builder().fallbackState(state)
```

In Ruby, create it and include it in the call's options:

```ruby
state = Anthropic::BetaFallbackState.new
# on the call: request_options: {fallback_state: state}
```

PHP creates it with `new BetaFallbackState()` and accepts it in two places, the `fallbackState` request option or the constructor's `state`.

**Step 2 (PHP only): watch the retries.** Set `onFallback` to be called before each retry. It is given the refused message, the entry about to be tried, and that entry's index. Nothing is set by default.

**Step 3: read the response.** Without streaming, all refusals are retried, including those with no credit token (the token that a refusal can supply for the retry). Each handover to another model puts one `fallback` block at the start of the message, and `usage` is that of the final request. PHP's behavior depends on the token: only a retry that carried one gets a block, and `usage.iterations` is then populated too. An exhausted list yields the last refusal exactly as it was received.

**Step 4: handle a failed retry.** Java raises the error. PHP raises it as well, though a 400 on a retry with a token first prompts one resend without the token. Ruby continues to the next entry and returns the refusal when the last entry fails.